**My understanding is that on Google Cloud only the Anthropic managed offering streams tool arguments early, and the Google managed one makes you wait for the whole parameter. Correct?**

That's mistaken. Fine-grained tool streaming works with the Messages API, for all models, on Claude Models on Google Cloud (Anthropic managed) and on Claude Models on Google Cloud (Google managed) alike. The feature delivers a tool's input as Claude generates it, skipping server-side buffering and JSON validation.

If you see each parameter arrive only once it is complete, check the tool definition. Omitting `eager_input_streaming` gives standard buffered streaming unless the request sends the `fine-grained-tool-streaming-2025-05-14` beta header. Set the field to `true` on the user-defined tool, stream the request, and be ready for partial or invalid JSON.